**Three ingredients for uploading only the latest turn**

Long agent loops on Claude Platform can stop resending their whole history if three things are in place. The call goes to the Messages API endpoint `/v1/messages`. It carries the required beta header `message-threads-2026-08-12`. Its body includes a value that points to the previous response, such as:

```json
"thread": {"type": "continue", "previous_message_id": "<previous id>"}
```

Together these make up a continue request of the beta feature called message threads. An earlier create request must have started the thread, and `system` and `tools` are left out of the continue request.